The chief financial officer of a small manufacturer reads a memo that Claude produced about a newly served subpoena and wonders whether the company can skip paying a law firm.

The memo answers at the top. The template in the subpoena-triage skill of Anthropic's claude-for-legal litigation-legal plugin opens with a notice headed "NOT A SUBSTITUTE FOR OUTSIDE COUNSEL." It describes the memo as "a structured classification and scoping read to support fast decisions on deadlines, holds, and engagement." Every rule reference in it is a starting-point heuristic. Four kinds of work, the notice says, require licensed counsel familiar with the forum: jurisdiction-specific analysis, finalizing objections, motions practice, and merit calls on privilege. It also sets a threshold: engage outside counsel for any subpoena above routine third-party document scope. Unless this subpoena is that routine kind, the CFO should budget for the firm.